**How do I change an environment I already created through the Claude API? Is it a PATCH or a PUT?**

It's a POST. The Claude API's beta Update Environment method changes an existing environment's configuration with `POST /v1/environments/{environment_id}`. The `environment_id` is a string that goes in the URL path, and it looks like `env_011CZkZ9X2dpNyB7HsEFoRfW`. An example request carries the beta header `anthropic-beta: managed-agents-2026-04-01` and puts the new values in a JSON body:

```bash
curl https://api.anthropic.com/v1/environments/$ENVIRONMENT_ID \
    -H 'Content-Type: application/json' \
    -H 'anthropic-version: 2026-10-21' \
    -H 'anthropic-beta: managed-agents-2026-04-01' \
    -H "Authorization: Bearer $ANTHROPIC_API_KEY" \
    -d '{"description": "Python environment with data-analysis packages."}'
```

Because the request has a body passed with `-d`, curl sends it as a POST.